**What information about the role do I need on hand to complete the job-post-builder offer letter?**

Seven items fill the Position Details table in the offer letter template that belongs to the job-post-builder skill of Anthropic's Small Business plugin. They are the position title, the department, who the hire reports to (the manager's name and title), the employment type (Full-Time or Part-Time), the FLSA status (Exempt or Non-Exempt), the proposed start date and the work location. Location can be an office address, Remote or Hybrid, with the days on-site specified if applicable. The template's field reference adds that the job title should be the exact title as posted and that the manager is the direct manager. FLSA status is a US term, and outside the US it stands in for the local equivalent.